Late in a student project, a computer science undergraduate tries to join a test meeting from his Android app and gets a two-word rejection: "Invalid signature". He is using the Zoom Meeting SDK and does not know where to read about this failure.

The Zoom plugin for Claude, published under `partner-built/zoom-plugin` in Anthropic's knowledge-work-plugins repository, routes this error to a particular file. Its Android Meeting SDK reference, `skills/meeting-sdk/references/android.md`, says that for "Invalid signature" questions the file to use is:

```
signature-playbook.md
```

He opens that playbook next. The Android reference also gives general advice that applies while he works: collect logs and the specific error code, since many issues are version or parameter mismatches.